Someone who needs to design a complex data pipeline, run data transformations with dbt, or write a notebook in Spark or BigQuery SQL can find skills for each task in a single Claude marketplace plugin. The same plugin also covers orchestration of end-to-end workflows across Google Cloud's (GCP's) data ecosystem. These four task areas make up the listed scope of Data Agent Kit Starter Pack.